# Pre-merge checklist: Claude on Amazon Bedrock from Rust

Run through these four checks before merging a change that calls Claude on Amazon Bedrock with the Claude API Rust SDK, the `anthropic` crate. The SDK is in beta, so a minor release can change its interface.

**1. The Cargo feature is on.** Cloud platforms are opt-in, with one Cargo feature for each supported platform. Bedrock is enabled like this:

```bash
cargo add anthropic --features bedrock
```

**2. The client comes from the platform module.** Every supported platform has a client of its own under `anthropic::platforms`. A Bedrock Mantle client, meaning one from the `bedrock_mantle` module, is built for a region as follows:

```rust
let client = anthropic::platforms::bedrock_mantle::ClientBuilder::from_env()
    .region("us-east-1")
    .build()?;
```

Reject this client if the target model is available only on `bedrock-runtime`. Claude Opus 5.6 is such a model, and it has to go through the `bedrock` module.

**3. Construction starts at `from_env()`.** The platform's `Client::from_env()` and `ClientBuilder::from_env()` locate the default AWS credentials, or the default Google credentials on a Google platform. A chain that opens with `Client::builder()` searches for none, so flag it wherever the code relies on default credentials.

**4. Older models carry a version header.** Claude 4.6 and earlier models on Amazon Bedrock need an `anthropic-version` header on the call. Downgrading the crate is no alternative, since no older Rust release exists to pin. The value depends on the module that produced the client:

| Client module | Add to the call |
|---|---|
| `bedrock` | `.header("anthropic-version", "bedrock-2023-05-31")` |
| `bedrock_mantle` | `.header("anthropic-version", "2023-06-01")` |